A small architecture firm runs its Claude Enterprise MCP tunnel stack with Docker Compose on one server, giving Claude access to a project-files MCP server. The IT generalist recently routed it through the office's HTTP forward proxy. He has been scanning firewall logs to guess which way the traffic leaves.

The tunnel client can report this itself. Its `doctor` command shows how the client connects to Anthropic. On Docker Compose, he runs it in the deployment directory:

```bash
docker compose exec tunnel-client /tunnel-client doctor --config /etc/tunnel-client/config.yaml
```

He then reads the output for the two `relay.anthropic.com` hostnames. Each should have a `path` line that names the forward proxy and an `auth` line that starts with `OK`. If the check doesn't pass, he stops, fixes the cause and runs the command again, keeping the direct route open meanwhile.